Two .NET services with identical request code can call the Claude API under different API versions. This happens when one depends on an older major release of its client library and the other on a newer one, and the current API version changed between those two releases. Each service gets the API version that was current when its library's major version came out. The deciding value is the major version of the Anthropic C# SDK, published on NuGet as `Anthropic`, so aligning both services on one major version aligns their API version too.